# Briefing: the configuration behind diligence-issue-extraction

**Subject.** The diligence-issue-extraction skill in the corporate-legal plugin of Anthropic's claude-for-legal repository, which extracts deal issues from a virtual data room (VDR).

**Where its settings live.** Everything sits under `~/.claude/plugins/config/claude-for-legal/corporate-legal/`. The practice-level `CLAUDE.md` there supplies the diligence structure (categories and materiality thresholds) and the issues memo format. The file `deals/[code]/deal-context.md` adds thresholds specific to the deal and says where the VDR is. If that deal file is missing, the skill has Claude ask which deal is meant.

**What the thresholds do.** They limit the review. When a threshold covers only contracts above some value, the skill says not to review everything. Contracts are ranked by counterparty significance or by stated value, where the filename or metadata gives one, and read from the top until the threshold is reached or no documents remain in the category.

**What the memo format does.** It fixes the shape of each finding. The skill's sample template has an issue number and title, a category, a severity level under the house scheme, the documents (VDR path and name), the finding itself, and a recommendation such as price adjustment, indemnity, consent required, rep and warranty, or walk. If the seed memo used that layout, Claude is to use exactly that; a bulleted seed memo means bulleted findings.

**Matter workspaces.** The `## Matter workspaces` part of CLAUDE.md has an `Enabled` setting, `✗` by default for in-house users, which means practice-level context applies. When workspaces are enabled and no matter is active, Claude asks the user to run `/corporate-legal:matter-workspace switch <slug>` or say `practice-level`. It loads the active matter's `matter.md`, writes to `matters/<matter-slug>/`, and must not read another matter's files unless `Cross-matter context` is `on`.